Paid-search work across Google and Microsoft involves several focused Adspirer skills, and something has to decide where each task goes while keeping the brand context intact. Within the Adspirer Search Ads plugin for Claude, one skill handles that coordination and routing, with approval required before changes take place. That skill is named `adspirer-search-agent`.